**Why did my input token count go up after enabling citations on Claude?**

*Same document, same question. All I changed was adding `"citations": {"enabled": true}` to the document block, and now the request uses a few more input tokens. Is something broken?*

Nothing is broken. Turning on citations in the Claude API raises input tokens slightly, for two reasons. The feature makes additions to the system prompt, and your documents get chunked. Chunking means dividing the content into the smallest units that can be cited, such as sentences for plain text and PDF documents.

On the output side the feature is efficient: `cited_text`, the quoted passage returned with each citation, is not counted toward output tokens.